When a command in Claude Code's sandbox tries a site that the user has not allowed, it fails immediately, and the question about access comes later, on a card shown once the turn is over. Two key sequences answer the card: `Ctrl+X Y` for a permanent allowance and `Ctrl+X O` for one limited to the current session, after which Claude retries. This form of the sandbox network prompt dates from Claude Code 2.1.349.